An IT administrator named Tomás keeps his export tool configurable and wants a dropdown where staff choose an archive format, perhaps tar or 7z, when they save items made with Claude.

That dropdown would have nothing to offer. On the Compliance API's Download Code Artifact Content endpoint, `GET /v1/compliance/apps/code/artifacts/{artifact_id}/content`, the only query parameter is `multi_file_format`. It is an optional string, and `zip` is the one value it accepts. Tomás's real choice is whether to send it:

```bash
curl "https://api.anthropic.com/v1/compliance/apps/code/artifacts/$ARTIFACT_ID/content?multi_file_format=zip" \
    -H 'anthropic-version: 2026-10-21' \
    -H "Authorization: Bearer $ANTHROPIC_COMPLIANCE_API_KEY"
```

Although the parameter is optional in general, Claude Docs and Claude Sheets cannot be downloaded without it; such a request gets a `422` with `multi_file_unavailable`.